# Design note: when a scheduled compaction runs in the Go SDK tool runner

In the Anthropic Go SDK, the tool runner drives the conversation between Claude and your tools. With the `compact-2026-09-04` beta passed in `Betas`, `CompactBeforeNextTurn()` asks it to replace the history with a summary.

## The call is a schedule

Nothing is sent at the moment of the call. The runner waits for the turn in progress to end, with its tool calls executed, and a `pause_turn` turn is resumed to completion beforehand. Only then does it request the summary, adopt the compaction response as its history and proceed. One compaction can be pending, and a newer call supersedes the older.

## Edges of a run

| When the call is made | Result |
|---|---|
| Before the first turn | Compaction is the first request, unless the runner begins by resuming a stopped turn |
| During the last turn | The runner compacts, then stops, and the run's final message is the compaction response |

## Endings that cancel it

- The run ends on a truncated turn whose tool calls never executed (`max_tokens` is one cause). A warning goes to stderr.
- With the resumption beta, the run ends on a turn whose last complete block is thinking, a server tool call or a server tool result. The same warning applies.
- The run hits `MaxIterations`, the API call cap, or your code stops iterating.

## What the compaction request omits

The API refuses certain params alongside `Compaction`, so the runner drops them for that one request and restores them on later ones: `ContextManagement`, `StopSequences`, a `ToolChoice` of `any` or `tool` (the kinds that force tool use), and the output format. The output format covers `OutputConfig.Format`, `OutputFormat` and the `OutputConfig.Format` of every entry in `Fallbacks`.